**A colleague's design doc says we'll "allocate a reasoning budget of N tokens per request." What's that called, and should a new Claude project adopt it?**

That approach is extended thinking: Claude's reasoning gets a fixed token budget. It is deprecated, and it belongs to earlier Claude models, so a new project shouldn't be designed around it.

The alternative is adaptive thinking, where the amount of reasoning follows the request: little or none for a one-fact question, much more for a tricky bug. On the Messages API with `claude-opus-5-6`, for example, you set:

```python
thinking={"type": "adaptive"}
```

To push reasoning up or down, adjust effort, which changes how readily and deeply Claude thinks. Thinking also counts toward `max_tokens`, so leave room there for both reasoning and answer.